**How to get started with Claude in a law firm or legal department**

The steps below draw on the resources that Anthropic lists at the end of its guide "Claude for the legal industry." The order is one practical way through them.

**Step 1. Look at fit.** To explore how Claude fits your firm or legal department, the guide gives two routes. You can visit Anthropic's legal solutions page, or you can contact your Anthropic account team at sales@anthropic.com.

**Step 2. Find the plugins.** The legal plugins covered in the guide are open source, and Anthropic publishes them in a GitHub repository.

**Step 3. Follow a tutorial.** Claude.com hosts legal tutorials written as step-by-step guides, and installing the legal plugins is one of their topics. Others cover contract review, NDA (non-disclosure agreement) triage, legal research workflows, and more, so you can pick the one that matches the task in front of you.

**Step 4. Check for an existing skill before writing one.** The Claude skills catalog is Anthropic's public catalog of skills contributed by the community. The guide calls it useful for finding pre-built legal skills before authoring your own. A team that plans to write a legal skill can look through the catalog first to see whether a pre-built one is already there.